"Where are the CEO and CFO?" asks a strategy director, looking over an acquisition target profile that lists no executives. The profile came from the Corp Dev (Corporate Development) template of the tear-sheet skill in the S&P Global plugin, and the gap is deliberate. The template tells Claude: "Do not include a Management Team table."

Two reasons support the rule. No S&P Global tool returns executive data, a point the skill covers in its Data Integrity Rule 10. Filling the table from memory is ruled out as well, because management names drawn from a model's training data will be stale. A Corp Dev tear sheet produced with this skill therefore leaves the table out, and the director would need to get current executive names elsewhere.